**The sign-in URL in a Tunnel OAuth configuration**

A Tunnel OAuth configuration is one method by which Claude finds the OAuth endpoints for a connector on a Claude Enterprise MCP tunnel. Its **Authorization endpoint** field should hold a sign-in URL that members' browsers can reach. Set it this way when sign-in redirects to a tunnel address that doesn't load. With another method of finding endpoints, supply the reachable URL through that method.